An integration engineer at a furniture retailer maintains an internal order system and is checking whether a document processing tool can be wired to it through webhooks, the mechanism by which one service sends notifications to a web address in another. She wants to confirm that such connections can be both set up and torn down.

The Extend plugin for Claude, listed in the Claude marketplace with the tagline "Turn documents into structured data," includes four webhook tools. Two create things: `create_webhook_endpoint` and `create_webhook_subscription`. Two remove them: `delete_webhook_endpoint` and `delete_webhook_subscription`. Endpoints and subscriptions therefore each have a matching create tool and delete tool, which answers her question about both setup and cleanup.